Drawing in the Claude Code interface while also reacting to events is possible when a plugin supplies its hooks as JavaScript functions, which Claude Code invokes within its own process. A plugin built that way is called a mod. Anyone who already has ordinary hooks (automatic handlers written as shell commands, HTTP endpoints, MCP tool calls, LLM prompts or subagents) can keep them, since they continue to function next to a mod's function hooks.